Obedience to an instruction does not prove that the instruction is expensive. During one measured prompt cleanup for a Claude-powered app, the model complied with a plan-file instruction in 17 of 20 runs and paid no attention to a forced-reasoning ritual in the same prompt. Both were removed, with no saving, because turn count and context growth bound the per-run cost. The check that separated the followed scaffolding from the ignored scaffolding is called the engagement census.